A budget of 512 tokens might look right for a short task, but the Claude API won't accept it for extended thinking, the deprecated setting that fixes thinking depth on earlier Claude models. This fragment is rejected:

```json
{
  "thinking": {"type": "enabled", "budget_tokens": 512}
}
```

Any value below 1,024 draws a 400 `invalid_request_error` with this text:

```text
thinking.enabled.budget_tokens: Input should be greater than or equal to 1024
```

Raising `budget_tokens` to at least 1,024 resolves it, and exactly 1,024 is valid.